**Q: Which accounts can a Tres Finance ERP rule actually assign, and what value do I put in for each one?**

A rule can set seven account fields:

- `inventory_account`
- `income_account`
- `expense_account`
- `fee_account`
- `gain_account`
- `loss_account`
- `unrealized_gain_loss_account`

In the tres-erp-rule-suggestions skill of the TRES Finance plugin, the value assigned to a field is the account's UUID taken from `chart_of_accounts.txt`, the file holding the organization's chart of accounts. Each line of that file has the form `"<name>" (<value>)`, and the UUID is the value in parentheses after the account name. The example rule "ENA Inventory" sets `"inventory_account": "019cb750-28f8-72b7-8af0-8c9fba1d7555"`.